**Comparison: Fraud Review Before and After Inscribe's AI Risk Agents**

Inscribe makes AI Risk Agents, which use Claude to automate risk management for banks and fintechs. Anthropic's case study of the company contrasts manual review with the automated approach.

| Aspect | Before, with manual review | With Inscribe's Claude-powered agents |
|---|---|---|
| Fraud review time | 30 minutes | 90 seconds, a 20x reduction |
| Financial documents | Subject to manual review time | Authenticated by Claude, which cuts manual review time |
| Effect on institutions | Bottlenecks that hinder growth | Room for more cost-effective products and improved customer experiences |

Document verification is one of three tasks that the case study says Claude performs in the agents. For fraud detection, Claude looks for patterns and anomalies in application data and flags potential fraud. For risk analysis, it condenses complex financial data into summaries and supplies nuanced risk assessments.

The AI Fraud Analyst, one of the agents, shows what fits into the shorter review. Conor Burke, Inscribe's CTO and co-founder, said: "Our AI Fraud Analyst can detect fraud in images and PDFs, verify applicant details through KYC and KYB checks, uncover risky transactions, and provide auditable risk reports – all in about 90 seconds." KYC stands for know your customer and KYB for know your business.

End users see the difference too, according to the case study. Their applications are processed faster, and they potentially gain greater access to financial services. The case study states faster processing outright but describes wider access only as a possibility.